`claude-fable-5-2` replaces `claude-fable-5` as the model ID when Messages API code moves from Claude Fable 5 to Claude Fable 5.2. In Python:

```python
model = "claude-fable-5"  # Before
model = "claude-fable-5-2"  # After
```

The tokenizer, context window, output limits, API surface and always-on adaptive thinking match between the two. Breaking changes on Claude Fable 5.2 include these: forced tool choice is rejected, editing earlier turns invalidates thinking blocks, Claude Fable 5 can't read the new model's thinking blocks, and `computer_20251124` is rejected outside Amazon Bedrock.